**What's special about December 15, 2026 in project cost reports?**

It's the cutoff for how unassigned usage is listed. In the Claude usage and cost analytics API (beta, header `analytics-usage-cost-2026-08-24`), unassigned usage means usage that had no project when it occurred, such as usage from before a session was added to a project.

From December 15, 2026 (UTC) onward, that usage stays in the rows with no project. Unassigned usage from before that date can instead be listed under the project that its session had when the data was last calculated. One condition applies: the project's ID must start with `claude_proj_`. If it doesn't, as with the `chan_` ID of an upgraded project, the usage appears in the rows with no project.